**A saved token clipped by a database column**

A retailer's export worker lists local sessions, which run on users' machines, through Claude Platform's Compliance API. It stores its position in a short text column, and after a restart the request fails with HTTP 400 `invalid_request_error`:

```text
The page parameter is not a valid cursor for this request.
```

The two paginated local session endpoints, the list and the messages endpoint, return this body for any `page` value they cannot decode. A token that was truncated or altered after storage triggers it. So does one issued by a different endpoint or under a different parent organization.

In this case the column cut the token short. The developer widens it so the value survives intact. The fix for this error is to resend the unmodified `next_page` value from the previous response to the endpoint and session that issued it.